The server's path to its signing key, such as `/run/cma-server/agent-identity/signing-key.pem`, gets replaced when an MCP gateway for self-hosted Claude Managed Agents is tested. The test reads the key's path on the machine where it runs, so `key_file` becomes `./agent-identity/signing-key.pem`, for example, or `./compose/agent-identity/signing-key.pem` after a move into `compose`. That edit goes in a dedicated settings file containing just the server's `mcp` and `agent_identity` sections, and `limits.mcp_call_timeout` where the server sets it. The file, for instance `check-gateway.yaml`, is given to `cma-server check-gateway`.